An existing Anthropic commitment or pay as you go can cover the Claude usage that Anthropic bills after a customer links a Claude Platform organization, although some credits can't be used. These are the payment terms of linked billing, a beta feature of Omni Analytics open to organizations that Anthropic bills directly. The arrangement does not include any subscription charged by Omni Analytics, which comes as a separate bill.